**How many tools does the Graphify plugin give Claude, and which ones look like they're for navigating the code graph?**

The Graphify plugin's Claude Marketplace listing names 24 tools. Fifteen of them have names that point to finding symbols and moving through the indexed graph of code relationships:

```
graphify_find
graphify_find_seeds
graphify_node
graphify_callers
graphify_callees
graphify_references
graphify_imports_exports
graphify_file_neighbors
graphify_expand
graphify_rank_files
graphify_trace
graphify_render_subgraph
graph_stats
query_graph
shortest_path
```

Twelve of these carry the `graphify_` prefix, while `graph_stats`, `query_graph` and `shortest_path` do not. The listing gives the tool names without individual descriptions.